Requiring Claude Code users to opt in to fast mode each session is reversible, because their fast mode preference is still saved the whole time. The default on the Anthropic API is that fast mode enabled interactively carries over to later sessions on a supported model (for Fable 5.2, only when enabled while using that model). To restore this behavior, remove the following entry from the settings file that holds it: `"fastModePerSessionOptIn": true`.